**Two codes missing from the lookup table**

Rafael keeps a table in his internal admin tool that maps each failure from Workspace creation to a label for the support team. He filled it with the encryption key errors and the policy error, and anything else shows up as "unknown failure."

The Claude API's Create Workspace endpoint, `POST /v1/organizations/workspaces`, can return two more codes that belong in his table:

| `error.details.error_code` | HTTP status |
|---|---|
| `user_profile_not_found` | 400 |
| `sandbox_egress_restricted` | 403 |

Both values appear in `error.details.error_code` of the response body, like the endpoint's other codes. `user_profile_not_found` shares status 400 with codes such as `key_profile_mismatch`, so Rafael matches on the code string. He keeps the "unknown" row too, because any method can also return the general HTTP errors.